A customer service lead watches the engineering department next door put agents to work while her own pilot stalls. She asks what the developers have that her group lacks.

Anthropic's article "Don't let infrastructure slow down your agent build" suggests part of the answer. In Anthropic's analysis of nearly a million agent tool calls on its public API, made earlier in 2026, almost half were for software engineering. Anthropic thinks part of the reason is that software teams already have what an agent needs: code it can read, a place to run, and tests that show whether the work is right.

Most teams in an enterprise don't start with these, the article says. Anthropic offers this as a partial explanation only. The lead can still use it to take stock of what her agent can read, where it would run, and what would show its work is correct.